# How to get HD video working in a Zoom Video SDK web app

A Zoom Video SDK web app can ask for HD with `{ hd: true }` and still stay at 360p. The troubleshooting guide in the Zoom plugin for Claude (in the anthropics/knowledge-work-plugins repository) gives three possible reasons: SharedArrayBuffer is unavailable, the browser lacks HD support, or network conditions are holding quality down. In the steps below, `stream` is the media stream returned by `client.getMediaStream()` after `join()` completes.

**Step 1. Request HD only where it is supported.**

```javascript
if (stream.isSupportHDVideo()) {
  await stream.startVideo({ hd: true });
} else {
  console.warn('HD not supported');
  await stream.startVideo();
}
```

**Step 2. Test for SharedArrayBuffer.**

```javascript
const sabAvailable = typeof SharedArrayBuffer === 'function';
if (!sabAvailable) {
  console.warn('SharedArrayBuffer not available - add COOP/COEP headers');
}
```

**Step 3. Add the two server headers.** COOP and COEP are short for the header names below, and the server has to send both.

```
Cross-Origin-Opener-Policy: same-origin
Cross-Origin-Embedder-Policy: require-corp
```

**Step 4. Ignore the telemetry errors these headers cause.** With COOP/COEP in place, the console may show CORS errors for `log-external-gateway.zoom.us`. The guide explains that the headers are blocking Zoom telemetry, that the errors are harmless, and that the SDK keeps working.

**Step 5. Read the stream's own report.** Logging `stream.isSupportHDVideo()` and `stream.getVideoMaxQuality()` shows whether HD is supported and what the maximum quality is. The same object offers `getActiveCamera()`, `getActiveMicrophone()`, `isCapturingVideo()` and `isAudioMuted()`. For a view across participants, `client.getAllUser()` returns each person's `userId`, `displayName`, `bVideoOn`, `muted` and `audio`.